An engineering manager, Tomás, has one free afternoon for his team's training and wants proof that people finished. He needs to know how long a course on Claude tool use runs and what participants earn.

"Tool use with the Messages API" on Claude Academy fits that slot. It contains 9 lessons and takes about 1.5 hours. Eight of them are main lessons, which address one problem each, in order. Most begin with a short video, and each follows Meridian, a fictional engineering consultancy, as it fixes that problem. There is one graded quiz, and the completion badge goes only to learners who pass it. Tomás should enroll developers whose tool use already works, because the course doesn't teach the first round trip.